**Isn't `output_format` the field for structured outputs? That's what we used in the beta, and I'm getting 400s after cleaning up our headers.**

That field is deprecated. On the Claude API, the schema for JSON outputs now belongs in `output_config.format`, and that location works with no beta header at all.

Your cleanup probably removed the header that the older field depends on. A request that still uses `output_format` has to include the `structured-outputs-2025-11-13` beta header, and the API answers with a 400 error when it's missing.

You have two ways to fix it. The recommended one is to move the schema out of `output_format` and into `output_config.format`. If you need to keep `output_format` anyway, put the `structured-outputs-2025-11-13` header back on those requests.